`schema_compilation_rate_limit_exceeded` is an error code that accompanies a 429 on Claude Opus 5.6 and Claude Sonnet 5.6. It means the organization has used up its share of time for compiling JSON output schemas. Two fixes apply: retry the request later, or send fewer different schemas. On Amazon Bedrock and Vertex AI, the same exhausted share is reported with status 529 instead.